An IT coordinator at a regional museum keeps an inventory of the software her colleagues use. The communications team wants to ask Claude about website visitors, and she needs one line for her spreadsheet: what part of the add-on fetches the data, and what address does it talk to?

For the Windsor.ai for Web Analytics plugin, the Claude marketplace listing gives both. Under "What's included" it shows a connector, the component that links Claude to an outside service, named Windsor Web Analytics, and it states that this connects to mcp.windsor.ai. The plugin lets people ask about website and organic search traffic from Claude through Windsor.ai. In her inventory the coordinator records Windsor Web Analytics as the connector's name and mcp.windsor.ai as the host it connects to.